Aisha, a tech lead, has just worked out a rollout plan with Claude Code. Her team needs a shared task list, and she separately needs the same rows as a file for an import script.

For the shared version, she starts from an artifact template, one of the templates on her claude.ai account. She names the template or describes what she wants, such as "make a shared task spreadsheet" or "write this plan up as a doc for the team". Claude picks the matching template, fills it from her request and what the session already has, and gives her the link.

For the file, she names the format, such as `.csv`.

Templates need artifacts available in the session. Team and Enterprise organizations must have the template on, Enterprise custom roles must include it, and Docs and Sheets need the Claude Docs connector.